**What decides whether a server may ask the client for something**

Lucía's Model Context Protocol (MCP) server books meeting rooms, and it sometimes needs extra input from the client partway through. A simple scheduling script cannot handle such questions. She has been keeping a list of client names to decide whom to ask.

SEP-2575 ("Make MCP Stateless", created 2025-06-18) gives her a direct signal. Each request's `_meta`, typed `RequestMetaObject`, declares `io.modelcontextprotocol/clientCapabilities`, the optional features the client can handle for that request. Those declared capabilities govern what the server may include in the response stream. They also govern the server-to-client interactions that SEP-2322 (MRTR) embeds inline in responses via `IncompleteResult`.

Before embedding an interaction, Lucía's handler reads the capabilities on the request it is processing, not a name list or an earlier request. The proposal has Final status and is preserved as a historical record; current requirements are in the MCP specification and changelog.